**Does Claude Code's auto mode classifier see my CLAUDE.md? I put "never force push" in one inside a subfolder.**

It sees some CLAUDE.md content, but probably not that file. The classifier, which approves or blocks tool calls in auto mode, reads the CLAUDE.md content that loads at launch. Files that load on demand aren't added to that content when they load. A CLAUDE.md in a subdirectory of your working directory is one such file, and a path-scoped rule is another.

Move "never force push" into the CLAUDE.md at your project root. From there the instruction steers both Claude and the classifier. For rules meant to apply across many projects, use the `autoMode` settings block instead.